**Q: I've been writing code for years and dislike wizards. Does launch-your-agent hide all the API calls behind a friendly chat, as I suspect?**

It doesn't. One of the key decisions recorded in the CLAUDE.md of Anthropic's anthropics/launch-your-agent repository is to show the machinery, meaning the curl and `ant` commands, and not to hide it.

That choice follows from the audience. The skill is written for a self-directed technical founder working inside Claude Code and building on Claude Managed Agents. The README describes it as an educational skill that walks you through composing managed-agent primitives to solve your problem, and it warns that explaining each step makes the skill more token-intensive than a purpose-built agent would be.